The address `mcp.omnicasa.com` is the host that Claude's marketplace plugin for the Omnicasa real estate CRM connects to. That connection is handled by a connector bundled in the plugin, which carries the same name as the plugin and the CRM: Omnicasa. Users of the plugin sign in with their Omnicasa account.